Anthropic's frontend-design skill, in the claude-plugins-official repository, suggests a note-taking habit for Claude's design work. If Claude has a space where it can quickly jot down notes about what it has tried, doing so can help it in future passes. The skill grounds the suggestion in a comparison: human creatives have memory and always try to do something new.